The Files API is where a data table should go when Claude needs to compute over it. After the upload, Claude queries the file with code execution, and the rows never have to be pasted into the prompt. This suits aggregate work: sums, counts under a filter, group-bys and date filters. The alternative is heavy. In Anthropic's test, a public CSV of 1,862 rows placed directly in the prompt amounted to about 91,000 input tokens, and that load came with every request.